Oskar works on a game engine with thousands of source files. He doubts any assistant could take it all in, so he has started assembling a giant text file of the "important parts" to hand over before asking anything.

Claude Code doesn't need that file. The relevant concept is the context window, which is Claude's working memory. It can hold a lot, but it cannot hold everything at once, so Oskar's doubt is reasonable. This is where the agentic side of Claude Code comes in: Claude finds strategic ways to locate answers within the codebase without loading the entire thing into context. Oskar can ask his question directly, such as "Where is collision damage calculated?", and Claude Code goes looking in the engine's code for the answer.